If a developer's own search tool tells Claude about `discovered_tool_name`, the Claude API needs the matching definition in order to expand that name into something Claude can call. Returning the name in a `tool_reference` block isn't enough by itself. Each tool that the client-side search might point to has to be sent with the request as well, usually marked `defer_loading: true` so it loads only on discovery. The place for those definitions is the top-level `tools` parameter.